**Q: Approving `npm test` for the twentieth time today is getting old. Can I tell Claude Code that certain commands are always fine?**

Yes. Allow those specific commands in `.claude/settings.json`, and Claude will no longer ask each time it wants to run them. This is meant for commands you trust, and `npm test` and `git status` are typical examples. It's an option in addition to choosing a permission mode, the broader setting for what Claude can do without asking.

Claude Code settings also come in different scopes. They range from policies that apply across a whole organization down to one person's own preferences.